After a week of deliberately provoking a test agent for a chess-coaching app, a developer clears out all the trial sessions. He expects the write-ups about the agent's bad behavior to vanish with them, but a look at the database shows they are still stored.

This is how risk detection behaves in self-hosted Claude Managed Agents. The feature has Claude review agent sessions for risky behavior, and the resulting reviews stay in your database after you delete a session. Removing a session does not remove its review. His cleanup worked as designed, and he should treat sessions and reviews as two separate things when reasoning about what the database holds. The risk detection data handling details are the place to check for more on how these reviews are kept. Any session a check reviewed also had its content sent to his inference provider at that time.